At the end of each quarter, Julian from IT operations receives a list of staff changes for his company's Claude Console organization. This time an analyst is moving into engineering, two interns are leaving, and an administrator has resigned.

The Admin API handles most of that list. In the Python SDK (`anthropic>=1.1.0`), `client.beta.organization.users.update()` changes a member's organization role:

```python
import anthropic

client = anthropic.Anthropic(profile="admin")
analyst = next(iter(client.beta.organization.users.list(email="analyst@example.com")), None)
if analyst:
    analyst = client.beta.organization.users.update(analyst.id, role="developer")
    print(f"{analyst.email} is now {analyst.role}")
```

For the interns, `client.beta.organization.users.remove()` offboards them from the organization. The departing administrator is the exception, because admins can't be removed through the API. Julian's script should leave that person out of its removal step. Granting the `admin` role to a successor can only be done in the Console.